An agency consultant, Lena, has access to error tracking for several clients and worries that an assistant will point the daily report at the wrong one. The Sentry triage quickstart for Claude Managed Agents, in `anthropics/claude-quickstarts`, leaves that choice to her. Its `CLAUDE.md` tells Claude to use the installed Sentry plugin to list the organizations and projects the user can access, then to ask the user to pick the target. The instruction is "Never guess." The chosen slugs, the identifiers of the organization and project, go to the setup script:

```
./agents/setup.sh --org <slug> --project <slug>
```

If the plugin's MCP server, named `sentry`, is not authenticated, Claude is to ask Lena to run `/mcp` in Claude Code and sign in.